**Three Configurations for a Claude Customer Service Agent, Compared**

Model choice for support chat trades cost, accuracy and response time against each other. The table sets out three configurations in the order to try them. "Effort" refers to the effort level setting, which can be lowered to get faster replies.

| Order | Configuration | When it applies |
|---|---|---|
| 1 | Claude Opus 5.6 | The starting point, balancing cost, accuracy and response time |
| 2 | Claude Opus 5.6 at a lower effort level | Replies need to be faster |
| 3 | Claude Haiku 5.5 | Retrieval-augmented generation (RAG), tool use or long prompts still make replies too slow |

Row 1 is more than a compromise. Claude Opus 5.6 suits even the most complex support scenarios, the ones that call for deep reasoning across long, multistep conversations.

Row 2 comes before any model swap. Reducing effort is the first adjustment to make for speed, and a different model enters the picture only if that adjustment falls short.

Row 3 has its own effort setting to consider. Claude Haiku 5.5 is fastest at `low` effort, a level that suits chat and short tool tasks.

Reply speed should be kept apart from average handle time (AHT) when the rows are compared. AHT is the average time the chatbot takes to resolve an inquiry, so it spans the whole exchange. No fixed number serves as its target, because it varies widely with how complex the issues are. The general aim is an AHT below that of human agents, which makes the human figure the reference point for all three configurations.